On Claude Platform on AWS, `aws:SourceArn` narrows what the service principal `aws-external-anthropic.amazonaws.com` can reach through the key policy of a customer-managed encryption key (CMEK) in AWS KMS. That principal is common to all organizations on the platform. With the condition in place, its access covers only workspaces in the AWS account that hosts your organization. Two statements in the sample policy name the principal, one for cryptographic calls and one for `kms:DescribeKey`, and each has to keep the condition. The sample writes it this way:

```json
"ArnLike": {
  "aws:SourceArn": "arn:aws:aws-external-anthropic:*:<AWS_ACCOUNT_ID>:workspace/*"
}
```